Eating more carrots on a doctor's recommendation is something most people do without question, whereas surgery is something they would probably check with a second opinion. The same doctor gets different amounts of scrutiny in the two cases. This carrots-and-surgery example is offered as a model for trusting AI answers in a Claude Academy tutorial named "Can you trust what AI tells you?"